`sandbox_egress_restricted` is an error code that the Claude API's Create RBAC Group endpoint can return, paired with HTTP status 403. The code is the value of `error.details.error_code` in the response body. It is not the only possible failure: `POST /v1/organizations/rbac_groups`, a beta endpoint for Claude Enterprise organizations only, can also return the general HTTP errors of the Claude API.